**Q: There's a "Use auto mode during plan" toggle in `/config` in Claude Code. What does it change?**

That toggle is the Boolean setting `useAutoModeDuringPlan`. It decides whether the auto mode classifier reviews shell commands while you are in plan mode.

The default is `true`, which behaves the same as leaving the key unset: when auto mode is available, the classifier can review shell commands during planning. Set it to `false` and you get a permission prompt for every command that falls outside the built-in read-only set.

To switch the classifier review off in a settings file:

```json
{
  "useAutoModeDuringPlan": false
}
```

The key belongs in user, local or managed settings, and cloud sessions can ignore a `false` in a user or local file.